An engineer at a fitness-tracker company wants to edit refund wording without disturbing the answers about device setup. Right now a single prompt handles every ticket, and each edit affects all of them.

A two-step workflow on Claude Platform separates them. A workflow is several requests to Claude in an order her code sets, and for support tickets it could run like this:

1. A first request sorts the ticket into one of three kinds: refund, technical question, or general question.
2. Her code sends the ticket in a second request, with the prompt and help articles for that kind of ticket.

Each kind now has its own prompt, so a change to the refund prompt doesn't touch the technical replies. The second request can't start until the first finishes, so customers wait longer, and her test has to show more accurate replies.